A data engineer, Ravi, has an MCP (Model Context Protocol) server written with the official Python SDK. He wants it to call a client's URL when a pipeline finishes, and he was about to fork the SDK to add that.

SEP-3415, the MCP Events extension proposal created 2026-10-05, listed an implementation that avoids the fork. `mcp-webhook-events` (https://github.com/s1980amber-commits/mcp-webhook-events) works on top of the official MCP Python SDK and adds three things: `events/list`, which lists the server's event types; `events/subscribe`, which registers an `https` callback URL; and signed webhook delivery to that URL.

The SEP listed it as a server implementation, so it covers Ravi's side and not the client's. The SEP also cited a field report describing it interoperating end to end with a deployed third-party client over webhook delivery, including the verification handshake.